**Two leading bytes before the JSON**

When an Access Transparency event is hashed for the beta transparency log on the Claude Compliance API, the SHA-256 input begins with two single bytes that have separate jobs. First comes `0x00`, the prefix for hashing an entry. Next comes the schema-version byte, such as `0x02`, which is part of the entry. The UTF-8 canonical JSON follows. Higher in the Merkle tree, pairs of hashes combine as `SHA-256(0x01 || left || right)`. Both formulas come from RFC 6962, and the first, `SHA-256(0x00 || entry)`, is the leaf hash.